Checking how performance stands against budget, finding the variance that explains a figure's movement, and setting one scenario beside another are three jobs that a team can bring to Claude. Each runs on the very numbers that the team already uses for planning. The Claude marketplace listing that names these uses belongs to the Abacum plugin.